**My company raises money before operations start and again later. How does the 3-statement-model skill verify the equity raises?**

Two checks handle this in the formula reference of the 3-statement-model skill (model-builder plugin, anthropics/financial-services), and both must equal 0:

```
Equity Raise Tie-Out:   = ΔCommon Stock/APIC (BS) - Equity Issuance (CFF)  (must = 0)
Year 0 Equity Tie-Out:  = Equity Raised (Year 0) - Beginning Equity (Year 1)  (must = 0)
```

The Equity Raise Tie-Out takes the change in Common Stock/APIC on the balance sheet (BS) and subtracts Equity Issuance reported in cash from financing (CFF). The Year 0 Equity Tie-Out confirms that the equity raised in Year 0 equals Beginning Equity in Year 1.